Three models were retired together on July 21, 2025, on the Claude API and other Anthropic-operated platforms, following a notice sent January 21, 2025. Anthropic's recommendations split them between two successors. `claude-sonnet-5-5` takes over from `claude-3-sonnet-20240229`, which is Claude Sonnet 3. `claude-opus-4-8` takes over from both `claude-2.0` and `claude-2.1`, the IDs of Claude 2 and Claude 2.1.